**My manager wants numbers on what Claude Code actually produces for the team, not how many tokens it uses. Which metrics should I chart?**

Three of the metrics that Claude Code exports through OpenTelemetry describe output. `claude_code.lines_of_code.count` tracks code additions and removals as a measure of productivity, and you can break it down by model. `claude_code.commit.count` and `claude_code.pull_request.count` help you understand the effect on your development workflows.

The per-model view is direct for lines of code, because that metric carries the `model` attribute. For commits, a per-model breakdown can only be approximated, by joining with the token or cost metrics on `session.id` and keeping the rows where `query_source` is `"main"`, since one session can span multiple models.